**Engineering manager here. What do we need in order to use Code Review, and what triggers it once we have it?**

Your organization needs a Claude Team or Enterprise plan and repositories on GitHub, and an Owner or Claude Ship admin has to turn Code Review on. From then on, two things can start a review: pull request activity, as determined by each repository's setting, or an `@claude review` comment from someone with write access. The reviews execute on Anthropic infrastructure. Check the exclusions before you plan a rollout: Code Review isn't available with Zero Data Retention enabled or the HIPAA configuration applied, and isn't yet available with customer-managed encryption keys (CMEK).